`client.messages.parse()` in the Claude TypeScript SDK works without Zod when the format comes from `jsonSchemaOutputFormat()`. The helper wraps a plain JSON schema for structured outputs, the feature that makes Claude's response follow a schema.

```typescript
import { jsonSchemaOutputFormat } from "@anthropic-ai/sdk/helpers/json-schema";

const client = new Anthropic();

const response = await client.messages.parse({
  model: "claude-opus-5-6",
  max_tokens: 1024,
  messages: [
    { role: "user", content: "Extract the city: our office moved to Lisbon." }
  ],
  output_config: {
    format: jsonSchemaOutputFormat({
      type: "object",
      properties: { city: { type: "string" } },
      required: ["city"],
      additionalProperties: false
    } as const)
  }
});
```

Conformance to the schema comes from the API. The helper runs no check of its own on what comes back.